**Memory store (Claude API, beta)**

A memory store is a Claude API object of type `memory_store`, represented in responses as `BetaManagedAgentsMemoryStore`. It is a named container that holds agent memories, and it is scoped to a workspace. To put a store to use, attach it to a Managed Agents session through the session's `resources[]` list. The store is then mounted as a directory that the agent can both read from and write to. The endpoint that creates memory stores is in beta and needs `agent-memory-2026-07-22` or `managed-agents-2026-04-01` in the `anthropic-beta` header.